Once an agent is defined and an environment is configured in Claude Managed Agents (beta), the next step is to put the agent to work on a specific task. The instance that runs inside the environment (the configuration for where runs happen), carries out that task and generates outputs is called a session. After starting one, your application streams the agent's responses.